**Helper resends the entire conversation on every single turn**

*Hi all, odd one. My logs show the SDK thread helper getting a 404, uploading our very long conversation again, and then doing exactly the same thing on the next turn. How do I break the cycle?*

A continue request that still returns a 404 right after a replay suggests that the Claude API might be unable to store that conversation. A very large one is an example. Send it as an ordinary Messages API request without `thread`.

The SDK thread helper for message threads (beta, header `message-threads-2026-08-12`) makes that switch when you create it with `unsupported_request_behavior` set to `continue_unthreaded`. Without that setting, it replays on every turn. With async tools, `status: "running"` results can also repeat the error, so a second 404 doesn't always point to storage.